**Decision guide: which dependencies to request early**

Anthropic's article "Don't let infrastructure slow down your agent build" argues that requesting dependencies early speeds up the agent development life cycle. Each requirement, such as expert knowledge, production data or access to internal systems, often depends on another team. The delays accumulate and add months to the time it takes to reach production. Of 15 Anthropic forward deployed engineers asked about recent deployments, 14 reported that the needed infrastructure was missing when work began.

**If a system has no API,** ask its owner. Without API access the agent has no tool to call in production. Exposing it is the system owner's work and can take months, depending on the organization.

**If the system was built for people,** ask about capacity. Anthropic finds this frequently overlooked: rate limits that suit a human clicking usually aren't set for multiple concurrent agent tool calls.

**If production MCP servers don't exist yet,** request them. One project waited about two months.

**If realistic data is unavailable,** start that request too, since data access took about five months on one project. A set of 20 to 50 simple tasks drawn from real failures, as "Demystifying evals for AI agents" recommends, remains a great start. More complex agents need more complex test cases, though, and hand-labeling by the operations team tends to be postponed because it competes with running the business.

**To check for gaps,** compare the project with the article's seven pieces: backend access and capacity, test case schema and data intake, MCP gateway, agent runtime, observability platform, evaluation harness, and agent release CI/CD pipeline. Security, governance and compliance also apply, but most enterprises settle those when first adopting Claude.